**Adding type hints to my Claude message thread code. What do I import for the history list and the reply in the Python SDK?**

Both types come from `anthropic.types.beta`. Message threads are a beta feature of the Messages API (`message-threads-2026-08-12`), called through `client.beta.messages.create`. Use `BetaMessageParam` for the messages you store and send, and `BetaMessage` for the reply:

```python
import anthropic
from anthropic.types.beta import BetaMessage, BetaMessageParam

client = anthropic.Anthropic()
history: list[BetaMessageParam] = []
previous_id: str | None = None

def send(new_messages: list[BetaMessageParam]) -> BetaMessage:
    ...
```

`history` is your own copy of the whole conversation, which you need for replays when you send `thread` yourself. Its entries and each turn's new messages share one type, so `history + new_messages` can be passed as `messages` on a create request.